A backend developer named Tobias added a custom command file for database migrations, but typing `/` in Claude Code doesn't list it, and Claude never uses it. He called the subfolder that holds it `<db>`.

The angle brackets are the cause. Claude Code refuses the name that a skill or command goes by when it holds `<`, `>`, hidden, direction-changing or blank-like characters, or exceeds 256 characters. That name can be a skill's directory name, a command file's name, or the command file's subfolder. An item refused this way is not loaded: it is absent from the `/` menu and Claude can't invoke it.

To confirm, Tobias starts `claude --debug` and searches the debug log for `[names]`. The line for an unloaded item reads:

```text
<name> is not offered
```

He renames the subfolder and restarts the session.